To pass Zoom's webhook URL validation, a server returns two values in JSON with status 200: the `plainToken` found in `req.body.payload`, and an `encryptedToken` derived from it. The derived value is the hex HMAC-SHA256 digest of the plain token, computed with the webhook secret as key. In `webhook-server.md`, a rest-api skill example of the Zoom plugin in anthropics/knowledge-work-plugins, this Challenge-Response Check step is done by the function `handleCRC`.

```javascript
const encryptedToken = crypto.createHmac('sha256', WEBHOOK_SECRET_TOKEN).update(plainToken).digest('hex');

res.status(200).json({ plainToken, encryptedToken });
```